**Decision Guide: Acting on a Feasibility Verdict**

A report produced by `prompts/00-feasibility.md` in the Claude Code Migration Kit (anthropics/code-migration-kit-with-claude-code) ends by saying whether to migrate a codebase to another language now, later, or not at all. These questions help in reading it.

**Is the case for leaving grounded in this code?** The prompt has the analysis start from pain instances found in the repository, not from the current language's reputation. Each claim should show a file path or a count that was really gathered, or else be labeled an assumption. If the codebase was too large to read fully, look for a statement of what was sampled and what was skipped.

**Is there a judge?** A judge runs against both old and new code through the public surface, and the prompt holds that a migration without one has no exit condition. The report counts tests that hit the public surface, which carry over, against tests that import internals, which die with the old language, and gives three examples of each kind.

- If enough tests survive, they serve as the judge.
- If too little survives, the verdict must list "build the judge first" as a pre-Step-1 task. Run `prompts/00b-judge-setup.md` after the feasibility gate and before Step 1, seeded with the report's sketch of parity scenarios to check against the old code.

**What if the verdict is "don't"?** The prompt accepts that as a valid outcome of a fully sketched plan.

**What could change the verdict?** The report names exactly one such fact, chosen from things the repository itself can't reveal, and explains how to check it in under a day. Its closing record of what was read and what was run shows the basis for the verdict.